**MCP Inspector secret store: what it keeps out of config files**

The secret store is where the MCP Inspector, the Model Context Protocol tool with web, CLI and TUI clients, puts credentials instead of writing them into `mcp.json`, `client.json` or `oauth.json`. Because of that separation, those three files can be shared, committed or synced without exposing the credentials. One field is not covered: a server's `headers` are written to `mcp.json` verbatim. If a header value is itself a credential, it remains readable in that file.